# Managing Claude Code plugin marketplaces: four places compared

A marketplace is a catalog from which Claude Code installs plugins. You can manage marketplaces from the shell, with slash commands in a session, from the `/plugin` panel, or in the VS Code extension.

## Shell and session commands

| Action | Shell | Session |
| :- | :- | :- |
| List | `claude plugin marketplace list` | `/plugin marketplace list` |
| Update a listing | `claude plugin marketplace update <name>` | `/plugin marketplace update <name>` |
| Remove | `claude plugin marketplace remove <name>` | `/plugin marketplace remove <name>` |

## The `/plugin` panel

Its **Marketplaces** tab lists each marketplace you registered and the source of each. Select one to browse its plugins, update its listing, remove it, or turn auto-update on or off. Expect auto-update to be on by default for marketplaces added from claude.ai, for `claude-plugins-official`, and for the other official marketplace names apart from `knowledge-work-plugins` and `first-party-plugins`.

## The VS Code extension

Type `/plugins` (plural) in the prompt box and open the **Marketplaces** tab. To add a marketplace, enter a GitHub repository, URL, or local path. To update its plugin list, click the refresh icon. To remove it, click the trash icon.

## Before removing one

Removing a marketplace can uninstall the plugins that you installed from it. In the `/plugin` panel, **Remove marketplace** shows a list of those plugins before you confirm. In VS Code, the removal prompt names the installed plugins, and you should check them before confirming.